# `request_uri` and `refresh_token`: two optional values compared

An app that uses Sign in with Claude can receive two values from `auth.claude.com` that the basic flow never produces. They solve unrelated problems. Signing in with Claude is a Beta Service, so the details here can change during the beta.

| | `request_uri` | `refresh_token` |
|---|---|---|
| Job | The browser carries it, with the client ID, in place of the sign-in values | Gets a new ID token without sending the user back to Claude |
| How you ask | Pushed authorization request (PAR) to `/v1/oauth/par` | **Offline access** plus the `offline_access` scope |
| What limits it | 600 seconds | Its sign-in connection, which can be ended |

## The `request_uri`

When a PAR succeeds, the status is HTTP 201 and the body looks like `{"request_uri": "urn:ietf:params:oauth:request_uri:EXAMPLE", "expires_in": 600}`. When it returns an error, the back end must not redirect the browser. Python code that uses `httpx` enforces this through the order of two lines, where `response` is the result of the `httpx.post` call:

```python
response.raise_for_status()
request_uri = response.json()["request_uri"]  # valid for 600 seconds
```

## The `refresh_token`

Getting one takes a setting and a scope. Open the app's **Permissions** tab and turn on **Offline access**. Then add `offline_access` to `scope` in the authorization request, which is Step 1 of the flow. The user sees the effect on the approval page, which asks whether the app may keep this access without another sign-in.

The token belongs to a sign-in connection. You, as the developer, can end that connection, and the user can too.